An oncology fellow designing her first study needs established ways to measure tumor response, patient well-being and day-to-day ability. The clinical-trial-protocol skill in Anthropic's anthropics/healthcare repository lists common validated instruments for Claude to consider. For quality of life it names EQ-5D-5L, EORTC QLQ-C30 and SF-36. Functional assessments include Karnofsky, ECOG and the Barthel Index, and cognitive assessments include MMSE and MoCA. Symptom scales are disease-specific. The imaging criteria are RECIST v1.1 for solid tumors and Lugano for lymphoma. These are examples, and the skill says to use those appropriate for the indication. If her trial enrolls patients with solid tumors, RECIST v1.1 is the listed imaging criterion; if it enrolls patients with lymphoma, Lugano is.